"How do I make it think the job through first?" a bootcamp student named Wren asks her mentor. She has Claude Code open on her recipe-sharing app and wants a proposal for adding user accounts before any edits happen.

The feature she needs is plan mode, in which Claude can't edit files and instead reads files and runs shell commands to work out an approach. To enter it in Claude Code, Wren presses Shift + Tab. The shortcut cycles through modes, so she keeps pressing it until the status bar shows "plan mode on".

The status bar is her confirmation. Once it shows those words, she writes her prompt about user accounts, and Claude returns a plan of action for her to review.